**Q: What does the commercial-legal plugin's NDA triage look at in the definition of Confidential Information?**

The nda-review skill in Anthropic's commercial-legal plugin checks three things there. The first is scope: whether only marked material is covered or everything disclosed. The second is the marking requirements. The third is the oral-disclosure confirmation windows. Each is measured against the team's playbook, its recorded contract positions, which live in `~/.claude/plugins/config/claude-for-legal/commercial-legal/CLAUDE.md`. If the playbook is silent on any of the three, the skill tells Claude to ask.